The sandbox image in the `openshell-policy` quickstart of Anthropic's claude-quickstarts repository copies the two files of NVIDIA OpenShell's policy advisor guide to `/etc/openshell/skills/`. It does so in place of OpenShell's supervisor, whose own installation of the files never arrives under the 0.1.2 docker driver. The bundled copies come from OpenShell v0.1.2, and the quickstart tells users to replace them with the same files from the OpenShell release they run.